# How to Generate a Presentation with the `pptx` Agent Skill (Python)

Agent Skills are folders of instructions, scripts, and resources that give Claude additional capabilities. This walkthrough uses Anthropic's pre-built PowerPoint Skill with the Claude API's Python SDK and the model `claude-opus-5-6`.

**Step 1: Check the prerequisites.** You need credentials for the Claude API, or for a cloud platform where Skills are offered. You also need to send the code execution tool in the `tools` array of the request.

**Step 2: Pick the Skill ID.** Anthropic's pre-built Skills have short IDs: `pptx`, `xlsx`, `docx`, and `pdf`. Their `type` is `anthropic`. Anthropic maintains them and every user has access, so there is nothing to upload. A presentation calls for `pptx`.

**Step 3: Declare the Skill.** Skills go in a `skills` list inside the `container` parameter. Every entry must carry `type` and `skill_id`. A third field, `version`, is optional and lets you pin the Skill to a particular version.

**Step 4: Send the request.**

```python
client = anthropic.Anthropic()

response = client.messages.create(
    model="claude-opus-5-6",
    max_tokens=4096,
    container={
        "skills": [{"type": "anthropic", "skill_id": "pptx", "version": "latest"}]
    },
    messages=[
        {"role": "user", "content": "Create a presentation about renewable energy"}
    ],
    tools=[{"type": "code_execution_20250825", "name": "code_execution"}],
)
```

The `container` argument names the Skill, the user message describes the presentation in ordinary language, and the `tools` argument supplies the code execution tool, with type `code_execution_20250825` and name `code_execution`.